Tomás, a data engineer at a growing retailer, is weighing two ways to let non-technical coworkers answer their own questions: build big flat tables anyone can query, or give each team its own fenced-off reporting area.

Anthropic's June 3, 2026 article on self-service data analytics with Claude describes drawbacks to both traditional routes. Wide, denormalized tables, according to the authors, often lead to overlapping views with inconsistent definitions as the business scales, and they do little for employees with little desire to learn SQL. Ringfenced environments have a different cost: they often miss the long tail of business questions, and they lead to metric and dashboard bloat as teams silo their work. The article presents large language models as an additional path that avoids those challenges, while warning that it can create a false sense of precision.